**Q: While reading agent configs through the Anthropic Terraform provider, I found `server_tool_results` under the `web_fetch` settings. Which tools does it refer to, and what applies if nobody set it?**

It refers to two tools, `web_search` and `web_fetch`. Within the `anthropic_beta_agents` data source, the read-only attribute `items.tools.agent_toolset_20260401.configs.web_fetch.url_sources.server_tool_results` says which of those two tools' results contribute URLs that may be fetched. When nobody has set it, the value is null, and null allows both: URLs from `web_search` results and URLs from `web_fetch` results. Custom tools are outside its scope, because their results are described by the neighboring `client_tool_results` attribute under the same `url_sources` object.